"Respond Quickly" is the second best practice in the Zoom plugin's Team Chat webhook guide (partner-built, in Anthropic's knowledge-work-plugins repository). According to the guide, Zoom expects a 200 response within 3 seconds. The recommended handler therefore verifies the signature, replies at once, and leaves the real work to asynchronous processing:

```javascript
app.post('/webhook', (req, res) => {
  verifyZoomWebhookSignature(req);
  
  // Respond immediately
  res.status(200).json({ success: true });
  
  // Process asynchronously
  processWebhookAsync(req.body);
});
```

Awaiting a slow LLM call before sending the response may time out, the guide warns.